The ncr-writeup skill in Anthropic's Claude for Manufacturing plugin tells Claude never to invent a requirement when none can be found for a nonconformance report (NCR). Instead, Claude is to set `requirement_not_locatable: true`, leave `requirement_cited` null, and flag the NCR as blocking. Citing the plugin's shared file `absent-is-not-zero.md`, the skill explains that a plausible-looking tolerance nobody can trace is worse than an admitted gap, "because it will be believed and then defended to a customer."